A site reliability manager at a grocery delivery service notices that three of her teams all learn about outages in the same chat app, and then each one starts its investigation from nothing. She asks whether the investigation could begin where the warning lands.

At Carvana, the online car retailer, it does. Anthropic's case study says Carvana's retail science, verification, and wholesale platform teams all get their initial alerts in Slack. Claude Tag monitors the Slack channels where production monitoring warnings show up and automatically begins investigating. Alex Devkar, Carvana's SVP of Engineering and Analytics, described the path: "Our teams are using Claude Tag to move from a production alert in Slack to investigation, a pull request, human review, and ultimately resolution." Human review remains a step between the pull request and the resolution.